Museum visitors ask an exhibit guide app everything from "Where is the café?" to detailed questions about Bronze Age trade. After a change to the reasoning settings on Claude Sonnet 4.6, the backend crashes on some replies. Its parser assumes a reasoning block always arrives first and the answer second.

That assumption came from extended thinking (`thinking.type` set to `"enabled"`), where Claude thinks at the start of each assistant turn. The app now uses adaptive thinking (`"adaptive"`), where Claude Sonnet 4.6 thinks when the request calls for it. A Claude API response can therefore contain no thinking block at all.

The fix is to select content by block type, not by position. In Python:

```python
for block in response.content:
    if block.type == "text":
        print(block.text)
```

This loop prints the answer whether or not thinking came before it. Any other code that expects thinking in every response needs the same update.